**`$.agent.register refused: the hooks module that made the call is no longer loaded`**

This Claude Code line means that a mod's agent wasn't registered:

```
first-mod: $.agent.register refused: the hooks module that made the call is no longer loaded (it was reloaded or removed)
```

The mod was reloaded or unloaded before the call. Reloading loads a fresh copy of the hooks module, the code that holds the mod's hooks, and the call came from code still running in the old copy, such as a hook that hadn't returned yet. A hook that doesn't catch the rejection fails, and Claude Code skips it.